**Automatic caching and the 4 breakpoint slots**

Automatic caching on the Claude API, enabled by a top-level `cache_control` field where supported, uses one of the 4 cache breakpoint slots that a request has. It can share a request with explicit breakpoints, which are `cache_control` markers placed on individual content blocks. When explicit markers already occupy all 4 slots, no slot remains for the automatic breakpoint and the request returns a 400. The fragment below uses two slots, one explicit and one automatic.

```json
{
  "cache_control": {"type": "ephemeral"},
  "system": [
    {"type": "text", "text": "<large shared prompt>", "cache_control": {"type": "ephemeral"}}
  ]
}
```